Priya sells managed IT support and keeps finding companies that are almost her kind of customer. She wants a consistent way to tell a strong match from a stretch.

In Anthropic's Small Business plugin, the lead-finder skill handles this with fit, which is 40% of a lead's score. Fit measures how closely a company matches the profile from `icp_method.md`, on a scale of 0 to 10:

- 9–10: matches every profile criterion.
- 7–8: matches the core criteria but is off on one secondary dimension.
- 5–6: plausible, but missing something that matters.
- 3–4: adjacent, and worth including only if signal (evidence of something happening right now) is strong.
- 0–2: not included.

A prospect of Priya's that meets all her core criteria and misses one secondary point earns 7 or 8. An adjacent company needs a strong trigger before it is worth a place on her list.